"Effortless Evaluations" is the name that Loopio's Claude Marketplace listing gives to one capability of the Loopio plugin for Claude. Under that heading, Loopio says the plugin puts knowledge in a team's hands and lets people easily find approved answers using content the team already trusts. Loopio is an AI-powered RFP (request for proposal) and proposal response platform, and using its plugin requires an active Loopio subscription.